No agent-specific spend limit applies to PR Steward until an administrator sets one. PR Steward is the fix-pushing agent in Claude Ship (Team and Enterprise plans, public beta), and its token usage is charged to the organization's usage credits, separately from the plan's included usage. For the initial setup in a GitHub repository, set that repository to **Manual (@claude steward)**.